SOC 2 Type II, ISO 27001:2022 and ISO/IEC 42001:2023 are certifications that Anthropic, the maker of Claude, holds. ISO/IEC 42001:2023 is the one that concerns AI management. The reports and certificates are available from the Anthropic Trust Center, although some of them are provided on request. The same security certifications apply to the Claude Team and Enterprise plans.